On weekly calls about an office renovation, a project coordinator is always the one typing notes, and afterward he spends another hour updating the shared plan with what was decided. He wants to know whether an AI could sit in and handle that while people talk. Anthropic has described such a feature, Claude Meetings, but announced it as coming soon in the article "More ways to work with Claude: Sheets, Whiteboards, and Interactive Connectors," so it was not part of what launched that day. According to Anthropic, Claude Meetings will let users add Claude to a call to do two things: take notes, and update the documents the team is working on during the conversation. For the coordinator, the plan would be revised while the call is still going.